**Q: Finance Toolkit plugin for Claude: I need my own API key for the long data history, right? Which provider?**

Yes. The Finance Toolkit plugin, listed in the Claude marketplace, requires a Financial Modeling Prep API key to access 30+ years of financial data. Financial Modeling Prep is the provider to look for, and the plugin's listing directs users to jeroenbouma.com/fmp (https://jeroenbouma.com/fmp) to obtain the key. Anyone planning to have an AI assistant work with that 30+ year span through Finance Toolkit should get the key from that address, since the listing states it as a requirement for that access.